Once a sprint is finished in Canopy, four views should reflect it. Recent activity on the dashboard mentions the completion. A Sprint Report lists the completed issues and compares commitment with completion. A Velocity Chart adds the sprint to its history, so two completed sprints both appear. A Burndown Chart for the selected sprint plots ideal versus actual lines. These checks form the reports scenario in `prompts/canopy/BUILD_PLAN.md`, the specification for the JIRA-like Canopy app in the archived repository anthropics/riv2025-long-horizon-coding-agent-demo.